Someone who wants to estimate the cost of a BigQuery query, audit metadata, or have GoogleSQL reporting planned and reviewed will find a plugin for those jobs in the Claude marketplace. The same plugin is also meant for building reliable reports of three kinds, namely ecommerce, Search Console and GA4 export. It is listed under the name Google BigQuery - Automations.app.